Brands produce some of their most sensitive assets inside a generative media platform, which makes data handling a concern for enterprise buyers. For that reason, enterprise customers of Runway receive privacy standards that include GDPR compliance, zero data retention and no training on their data, as described in Anthropic's customer case study about how Runway builds on Claude.